# Code review: a pull request against a project pinned to Anthropic Python SDK 0.5.0

**Context.** The project pins the Anthropic Python SDK (anthropic-sdk-python) at version 0.5.0, released 2023-10-18. The pull request reworks how the service configures its client and reads responses.

**Comment 1, base URL in code.** Passing an `httpx.URL` instance (the URL type of the httpx HTTP library) to `base_url` is fine. Version 0.5.0 is the release that added this.

**Comment 2, base URL from the environment.** The deployment notes expect the client to read its base URL from an environment variable. That support arrived in 0.7.0 on 2023-11-15, after the pinned version.

**Comment 3, raw responses.** The new code accesses raw response objects, the HTTP-level responses behind the parsed results. Access to them was added in 0.6.0 (2023-11-08). The branch that streams a raw response needs 0.10.0 (2024-01-18), and the branch that parses a custom response type needs 0.13.0 (2024-01-30).

**Comment 4, binary data and params.** Binary returns and a chunk size for binary responses both came in 0.6.0. The same release improved the file upload types and supported passing BaseModels, the model classes of the Pydantic library, to request params at runtime. The change uses all of these.

**Comment 5, retries.** The description says that failed requests are retried with exponential backoff, a wait that multiplies after each attempt. The client's retry behavior was changed to exponential backoff in 0.6.0, so the statement does not describe 0.5.0.

**Verdict.** Changes requested. Raise the pin to at least 0.13.0, the newest release that any of these comments depends on.